In a Claude Code Fable session on a provider other than the Anthropic API, auto mode classifier requests can go to Opus 5, or to the model named in `ANTHROPIC_DEFAULT_OPUS_MODEL`, even when the allowlist doesn't include it. That Opus fallback skips the allowlist check on those providers. It begins when `availableModels` excludes the default classifier model: affected requests move to an Opus model in Fable sessions and to the session model in other sessions. The behavior requires Claude Code v2.1.210 or later.